**Q: We mention `@Claude` in Slack and get "Claude Tag is unavailable because Routines aren't enabled for your organization…". I've hunted through the Claude Tag settings for a Routines toggle and can't find one. What am I missing?**

The switch to check is named **Scheduled tasks**, and it's at **Organization settings > Capabilities** (`https://claude.ai/admin-settings/capabilities#claude-code-routines`). If **Scheduled tasks** is off, an admin turns it on, and anyone can then mention `@Claude` again. If the switch isn't off and Claude Tag still gives this message, contact your account team.